**My budget script treats an empty `data` array from Claude's usage and cost analytics as "$0, all good". Safe assumption?**

No. The beta Usage and Cost Analytics API returns an empty `data` in situations that have nothing to do with zero spend.

First, the data may not have arrived. When nothing has landed yet for any part of the range, `data` is empty and `data_refreshed_at`, the marker for where complete data ends, is `null`. Have the script report that as "unknown".

Second, a filter may be wrong. An unknown ID or a misspelled `models[]` value matches nothing instead of returning an error. On Claude Enterprise, filters on `api_key_id`, `workspace_id` or `service_tier` also match nothing. Rerunning without the filter shows whether it caused the empty result.